# How to install the Claude desktop app on Ubuntu or Debian

Linux support for the Claude desktop app is in beta. Installing from Anthropic's apt repository means that new versions arrive with your system's regular package updates.

**1. Check the tools.** The setup uses `curl` and `gpg`, and fresh Debian and Ubuntu installations may not include them. If either reports `command not found`, install both:

```bash
sudo apt install curl gnupg
```

**2. Fetch Anthropic's signing key.** Success is silent, and failure prints a `curl:` error.

```bash
sudo curl -fsSLo /usr/share/keyrings/claude-desktop-archive-keyring.asc https://downloads.claude.ai/claude-desktop/key.asc
```

**3. Confirm that the key is Anthropic's.** Skipping this risks a later `apt update` failure with `NO_PUBKEY BAA929FF1A7ECACE` if the key is missing or wrong.

```bash
gpg --show-keys /usr/share/keyrings/claude-desktop-archive-keyring.asc
```

Exactly one fingerprint should appear: `31DDDE24DDFAB679F42D7BD2BAA929FF1A7ECACE`.

**4. Register the repository.**

```bash
echo "deb [arch=amd64,arm64 signed-by=/usr/share/keyrings/claude-desktop-archive-keyring.asc] https://downloads.claude.ai/claude-desktop/apt/stable stable main" | sudo tee /etc/apt/sources.list.d/claude-desktop.list
```

**5. Refresh the package lists and install.**

```bash
sudo apt update
sudo apt install claude-desktop
```

When `apt update` can't reach or verify a repository that belongs to another app, carry on with the install. When the error names `downloads.claude.ai`, go back and repeat the key and repository setup from the beginning.

**6. Start the app.** Pick **Claude** in the application launcher, or type `claude-desktop` in a terminal. Sign-in matches macOS and Windows: use a claude.ai subscription or your organization's SSO.